**Nullable schema fields**

Nullable fields are a deliberate feature of the extraction schema in the Claude Cookbook guide "Content policy enforcement with Claude". The ad-creative schema includes this example:

```
apr_disclosed                        boolean | null
```

Null is allowed because "couldn't tell" is a legitimate answer when Claude reads a piece of content. The rule engine works with three-valued logic, in which a missing value evaluates to unknown, so it treats null differently from false.